For managing infrastructure through configuration files from inside Claude Code, the Claude marketplace offers a plugin whose listing calls it a "Self-hosted, autonomous infrastructure-as-code tool, built on OpenTofu." OpenTofu is therefore the foundation the tool rests on. The plugin's name is Turf, and its listing page is at claude.com/marketplace/plugins/turf.